A manual tool loop and a raw schema are the way to handle tool use and structured output when PHP code calls Claude on Amazon Bedrock or Microsoft Foundry. The reason lies in the Anthropic PHP SDK's clients for those platforms. The beta tool runner sits under `->beta`, and structured output helpers are `StructuredOutputModel` classes. Through at least SDK 1.22.0, `->beta` is missing and those classes are not accepted on both `MantleClient` and `Foundry\Client`.